**I keep seeing a `done` flag on Zoom caption messages. What does the React example in the Zoom plugin actually do with it?**

In the `LiveTranscription` component for the Zoom Video SDK for Web, `done` decides where a `caption-message` payload goes. True means final: the key is removed from the interim `Map`, and an entry with `isFinal: true` is appended to the `transcriptions` state. False means interim: the entry is written into the `Map` with `isFinal: false`, and a copy of the array forces React to re-render.

```typescript
const key = `${userId}-${source}`;

if (done) {
  interimMap.delete(key);
  setTranscriptions(prev => [...prev, {
    displayName, text, timestamp, isFinal: true, source,
  }]);
} else {
  interimMap.set(key, {
    displayName, text, timestamp, isFinal: false, source,
  });
  // Force re-render
  setTranscriptions(prev => [...prev]);
}
```